The `status` of a remote session (a session in the cloud) guides the response to a `Remote session not found.` 404 from the Claude Compliance API. Confirm the ID and its status with the list endpoint:

```text
GET /v1/compliance/apps/sessions/remote
```

A session shown as `pending` can be retried after it leaves that status. A session that has dropped out of the list was deleted, and its transcript is not retrievable.